Key-based lookup is the recommended way to read values from Claude structured outputs, which cover JSON outputs and strict tool use (tools with `strict: true`). Position is an unreliable guide because only one group of properties has a fixed sequence: required properties in JSON outputs, which come back in the order the schema's `properties` declares them. Optional properties can move with most schemas, and strict tool inputs have no fixed order. Some rules differ on Claude 5.5 and earlier models.